How do you get a new tunnel token for an existing MCP tunnel through the setup component on Claude Platform? Run `setup init` again and hand it a string that differs from the one used last time. A deployment built from the Compose example or the Helm chart started with `1`, so `2` would count as a change and trigger rotation. The string goes in `--token-version`, a flag without a default. MCP tunnels are a research preview feature on Claude Platform.